**Code review: a plugin catalog sync that erases descriptions**

This Python function belongs to an internal catalog for a Claude Enterprise organization. It takes a plugin version returned by the Plugins API, already parsed from JSON into a dict, and copies it over the stored record. The organization uses a customer-managed encryption key.

```python
def merge(stored, version):
    stored.update(version)
    return stored
```

**Comment 1: a successful read can be incomplete.** When the encryption key is unavailable, Plugins API reads and lists normally keep succeeding. They return `display_name`, `description`, `manifest_version`, `release_notes`, and `components` as `null`, while the remaining fields look normal. This function would overwrite good stored values with `None`.

**Comment 2: the damage could cover the whole catalog.** Those five fields, along with the version's files, are what the key encrypts. During an outage the `null` values can appear on all plugins and versions in a response, and they say nothing about whether a value was declared. One sync run could blank every entry.

**Suggested change:**

```python
ENCRYPTED_FIELDS = {
    "display_name", "description", "manifest_version",
    "release_notes", "components",
}

def merge(stored, version):
    for name, value in version.items():
        if name in ENCRYPTED_FIELDS and value is None and name in stored:
            continue  # null may only mean the key is unavailable
        stored[name] = value
    return stored
```

The revised function keeps the last known value for an encrypted field and updates everything else.

**Comment 3: handle 503 in the caller.** Reads "normally" succeed, which is not a guarantee. A read or list can also return `503` while the key is unavailable. The caller should skip the merge for that request and should not treat the failure as an empty inventory.